The digest skill in Anthropic's Enterprise Search plugin covers the CRM and the knowledge base (the tool holding wiki pages) among the sources Claude gathers activity from. For the CRM, Claude is to collect opportunity stage changes, new activities logged on accounts the user owns, and updated contacts or accounts. For the knowledge base, it is to collect recently updated documents in relevant collections and new documents created in watched areas.